Priya already defines a helper agent in code for her support-triage app, and now she wants to add a reusable refund-handling procedure the same way, as an object passed in at startup. She has been searching the Claude Agent SDK options for a register function and can't find one.

There isn't one. The procedure she describes is an Agent Skill, and the Claude Agent SDK provides no programmatic API for registering skills. Subagents can be defined in the `agents` option, which is where her expectation comes from, but skills are created as files on disk. Priya should write a `SKILL.md` file in its own directory, such as `.claude/skills/refunds/SKILL.md`, and let the SDK discover it through the filesystem setting sources. The `skills` option doesn't create skills either. It controls which already discovered skills Claude can invoke.